**Student worksheets in the math version of `k12-lesson-differentiation`**

The `k12-lesson-differentiation` skill, published by Anthropic in the GitHub repository anthropics/k12-teacher-skills, adapts an existing lesson into below, at and above grade-level tiers. When the subject is math, its reference file, `references/math.md`, calls for one teacher-facing differentiation plan and three student worksheets. The worksheet documents carry the ids `worksheet_group_a`, `worksheet_group_b` and `worksheet_group_c`, where Group A is the Below tier, Group B the At tier and Group C the Above tier. Claude is told to keep them purely for students: no teacher notes, no look-fors and no rationale belong on these pages.

Four supports must appear on every worksheet, whatever its tier: a vocabulary glossary, sentence frames, the "If you finish early" anchor task and an open-ended reflective prompt. This requirement answers rubric O5, which asks for UDL (Universal Design for Learning) across all tiers. The four elements are pulled from the `shared` data, the store of content common to the documents, and so they match across tiers by construction.

Each worksheet follows one outline. It opens with a title that names the group and the lesson, then lines for name and date. A Vocabulary section with sentence supports comes next, followed by the problems and any add-ons meant for that tier alone. The "If you finish early" section and a "Reflect" section close the document.

Length is limited on both sides. A worksheet may run to 2 pages at most, and the teacher's differentiation plan to 3 pages at most.